**Our org owner just allowed a plugin build that failed its scan. Can my script promote it now, and is that approval final?**

You can promote it for as long as the Claude Enterprise Plugins API shows the version's `content_scan` (its content scan result) as `completed` with `warn`. The ordinary `warn` rules apply: members can be served the version, and you may select it:

```
POST /v1/organizations/plugins/{plugin_id}
{"served_version_id": "<the version's ID>"}
```

Don't treat the approval as permanent. If the version stops being allowed in claude.ai, the API switches to reporting the verdict of its newest completed scan. Should that verdict be `fail` or `unknown` while the version is served, members lose the plugin, and no earlier version is served in its place.